**Cache hits fall after adjusting thinking or effort mid-conversation**

A Claude API conversation that had been getting cache hits loses them after a settings change. Check whether the thinking type or the request-wide effort was altered, since the cached prompt includes both and content cached under the old values may no longer match. The safe practice is to fix `thinking.type` and the top-level effort at the start and leave them alone until the conversation ends. For a different effort level later on without losing the cache, the feature to use is per-message effort.